For usage billed by the token, the highest price in Anthropic's November 12, 2026 lineup was $8 per million input tokens and $40 per million output tokens, which belonged to Claude Fable 5.2. Half of that, $4 input and $20 output, was the rate for Claude Opus 5.5, and $2 input with $10 output applied to Claude Sonnet 5.5. The lowest rate, $0.10 input and $0.50 output, covered prompts up to 100k tokens on Claude Haiku 5.5, whose longer prompts cost $0.50 input and $2.50 output per million tokens.